The contact-research skill in the Common Room plugin states that no filter on Common Room's Contact object takes a social handle, whether from LinkedIn, Twitter/X or GitHub. Its Contact queries through `commonroom_list_objects` work from an email address or a name instead. When a user provides only a handle, the skill directs Claude to ask for an email, or for a name and company, before searching.